The README of the `examples/settings` folder in the anthropics/claude-code repository gives two tips about composing a Claude Code settings file. Settings files must be valid JSON. The README also suggests that users consider merging snippets from the example files, `settings-lax.json`, `settings-strict.json` and `settings-bash-sandbox.json`, to reach their desired configuration. Those examples are community-maintained and may be unsupported or incorrect.